**Defining an MCP tool that takes no arguments**

A tool without parameters still needs a schema in the Model Context Protocol, since the parameter schema has to be a JSON Schema object and cannot be `null`. MCP 2026-07-28 allows two approaches for the tool's `inputSchema`. The loose one lets through any object, even one with properties:

```json
{ "type": "object" }
```

The strict one admits nothing but an empty object, and it is the form the specification recommends:

```json
{ "type": "object", "additionalProperties": false }
```